Items can seem to be missing from a Claude API list when the code has read only one page, which is all that a list call in the beta Anthropic Rust SDK returns by itself. Printing the ID of every model calls for a loop that continues across page boundaries:

```rust
let mut models = client.models().list(ModelListParams::new()).auto_pager();
while let Some(model) = models.try_next().await? {
    println!("{}", model.id);
}
```

The loop contains no page requests of its own. The SDK fetches more pages when required, because the call is chained with `auto_pager()`.